A dream in Claude Managed Agents costs more as its input sessions grow: the cost scales roughly linearly with both their number and their length. Dreams, which are in research preview, are asynchronous jobs that take a memory store and 1 to 100 past sessions and produce a new, reorganized store. The recommended approach is to begin with a small batch of sessions, check the curation quality of the output, and scale up once it is satisfactory.